A legal drafting product runs on Claude under an arrangement in which Anthropic retains none of its data. Now the same company is starting a second product for hospital schedulers, and the developer hopes to add the healthcare configuration to the organization he already has.

On Claude Models on Google Cloud (Anthropic managed), that organization doesn't qualify. Enabling HIPAA readiness in the Claude Console requires an organization without a zero data retention (ZDR) arrangement. The fix is a separate organization, set up in another Google Cloud project.

The new organization must meet the pricing requirement itself: it also needs active negotiated pricing with Anthropic. After that, someone with the `roles/claude.admin` role opens the Claude Console for it and enables HIPAA readiness. Enabling is permanent for that organization, and an administrator can't reverse it.